The Claude for Manufacturing `onboarding` skill tells Claude how to respond when a plant names a supported connector (Microsoft 365, Oracle NetSuite, Infor M3 or Autodesk Fusion) in Step 1. Claude tests it at once and reports what it actually returns for that account, without assuming the standard schema. For the ERP, it checks the record types the plugin uses and asks the scope, revision, cost-field and work-order questions in `reference/erp-scope.md`. If the connector is not live, Claude quotes its row from the setup-steps table in `known-systems.md` word for word and never improvises steps.